**Is there a surcharge for workflow runs in Claude Managed Agents? I'm trying to work out what a run that fans out to lots of agents adds to my bill.**

A workflow run carries no separate price. In Claude Managed Agents, dynamic workflows (in beta) let an agent write a program, the workflow, that runs many other agents and combines their results; a run is one execution of that program. The tokens those agents consume are billed the same way as any other tokens in the session, at the rates of whichever model used them.

If you set a budget on the session, the run's model requests draw on it. When you write the budget amount, remember that it is in cents: "500" means $5.